A wealth manager logged in to her alternatives platform this morning, but the brief she is building in a new chat has no data from it. She needs to know whether to sign in again or flip a switch.

The alts-brief skill in Anthropic's Claude for Financial Advisors plugin tells Claude how to separate these cases. When `ListConnectors` returns entries, Claude is to read `enabledInChat`, not `connected`. An entry with `connected: true` and `enabledInChat: false` is authenticated but switched off for the current chat. In that case the skill has Claude tell the advisor that she can enable it in this chat, rather than reporting the platform as unconnected. The skill adds that a missing or `null` value for `connected` means unknown, not disconnected, so it is not grounds for telling her that the connection is gone.